`{"role": "system"}` can appear inside the `messages` array of a Claude Messages API request, where it is called a mid-conversation system message. The developer appends it at the point where a new instruction should begin to apply. Claude treats its contents as a system instruction and not as ordinary user text. Everything before the appended message is left untouched, so the cached prefix stays the same and the next request still reads it from the prompt cache. The feature needs a supported model, such as `claude-opus-5-6` or `claude-sonnet-5-6`.